**Omit offline_access for in-app Workforce Identity**

**Omit offline_access** is a **Connection** page field that, when turned on, keeps Claude Code's browser sign-in for in-app Workforce Identity from storing a refresh token. If **Scopes** is filled in, leave `offline_access` out of it as well; **Scopes** also applies to Claude Desktop. Developers then sign in again each time the token expires. While the sign-in flow is `broker`, **Omit offline_access** doesn't change Claude Desktop's sign-in.